**Three access questions answered on one page**

A new maintainer inherits a Google Cloud project where Anthropic operates the Claude API and management happens in the Claude Console at `platform.claude.com`. The maintainer asks which permissions exist, which roles are available, and which audit log types the offering has. All three answers are collected in a single reference, and that reference carries the offering's name in its own: "IAM permissions for Claude Models on Google Cloud (Anthropic managed)", where IAM stands for Identity and Access Management.